# A pairing session: "Why can't I see the agent thinking?"

Two engineers are looking at traces from a TypeScript service that drives a Managed Agents session on Claude Models on Google Cloud (Anthropic managed). They have set up OpenTelemetry tracing in the Anthropic SDK and nothing else.

**Priya:** I send an event to the session and a span shows up. I expected to see each model request that the agent makes afterward, and there are none.

**Tomás:** That span came from the SDK, which traces requests your code sends. An event to a session is one of those. The session, and the work the agent does inside it, are handled by a separate feature called API tracing.

**Priya:** So the model requests aren't being dropped?

**Tomás:** No. They are outside what SDK tracing covers. Set up API tracing and you get coverage of the agent's model requests, plus any tools that the API runs.

**Priya:** I wondered whether our platform was the problem.

**Tomás:** It isn't. SDK tracing lists Managed Agents on three platforms, and ours is among them. The others are the Claude API and Claude Platform on AWS. All models are supported on each.

**Priya:** Someone proposed moving this service to the other Google Cloud offering.

**Tomás:** Raise this point with them. Claude Models on Google Cloud (Google managed) lists SDK tracing for the Messages API and has no Managed Agents entry. Of the two Google Cloud offerings, the Anthropic managed one lists both APIs.

**Priya:** Then we stay where we are, keep SDK tracing for the events we send, and add API tracing for the session.